**`BetaMessageBatch`**

`BetaMessageBatch` is the object that `client.beta.messages.batches.retrieve()` returns in the Claude Cookbook's Message Batches API tutorial of October 8, 2024, which uses the beta namespace of the Anthropic Python SDK. It describes one batch, a group of Messages requests processed asynchronously. The printed object shows nine fields: `id`, `cancel_initiated_at`, `created_at`, `ended_at`, `expires_at`, `processing_status`, `request_counts`, `results_url` and `type`.

```python
import anthropic

client = anthropic.Anthropic()
batch = client.beta.messages.batches.retrieve("msgbatch_011FAkvqkL8pEskdyS3xdmNW")
print(batch)  # BetaMessageBatch(id=..., cancel_initiated_at=..., ...)
```